**I'm new to fund operations and someone suggested the AngelList plugin for Claude. What problem is it actually supposed to fix?**

Slow lookups. AngelList's listing in the Claude marketplace argues that fund managers spend too much time on lookups that should be instant, and it names four: capital call status, LP holdings, valuations and documents. LP stands for limited partner, an investor in the fund. With AngelList MCP, the service the plugin is built on, the listing says LP questions get answered on the spot, and workflows that used to take an email chain are handled in a single prompt. If an LP asks where a capital call stands, the idea is that the manager asks Claude and replies immediately.